**In-app Entra ID sign-in and refresh tokens in Claude Code**

In-app Entra ID sign-in has fixed scopes, and they include `offline_access`. When Claude Code signs in with the browser instead of the Entra broker on a connection that uses it, Claude Code stores the refresh token that Entra returns. No field on the **Connection** page changes this, unlike gateway, Amazon Bedrock proxy and in-app Workforce Identity connections, which have fields for storing no refresh token.